**Q: Claude Code just popped up a message saying my subagent asked for one model and got another. Where did that come from, and how do I fix it?**

That notice appears when an `availableModels` allowlist in your settings blocks the model set for a subagent. Claude Code runs the subagent on a replacement and shows both names: the model that was requested and the one used in its place. The notice is shown for a top-level subagent in an interactive session.

To run a particular model, find the blocked value, for example the `model` field in the subagent's definition, and change it to a model the allowlist permits. On Claude Code v2.1.242 or later, `/tasks` then shows the model on the subagent's row.